Which host a firewall must open for web search in Claude Desktop on third-party (3P) depends on the search provider that was chosen. The candidates are `api.exa.ai`, `api.tavily.com`, `api.search.brave.com`, and whatever host appears in a `customUrl`. A deployment that uses image search with Brave allows `imgs.search.brave.com` in addition. These perimeter firewall rules apply once built-in web search is configured through a built-in `websearch` server.